**Deleting the home-made plumbing**

Carlos wrote an agent that follows build notifications from an MCP server. Half his code is timers, retry loops, a file that stores the last position and a set of already seen IDs, and it still handles some events twice after a network drop.

The client SDK guidance of SEP-3415, the MCP Events extension (Final, created 2026-10-05, non-normative appendix), assigns that work to the client SDK, which manages all of the following transparently:

- choosing a delivery mode (poll, push or webhook)
- running poll loops
- the lifecycle of push streams
- webhook refresh cycles
- tracking the cursor, the opaque marker used to resume
- deduplication by `eventId`
- handling gaps and `truncated`, the flag for skipped events
- reconnection

With an SDK that follows this guidance, Carlos keeps only the subscription call and the code that processes each event, as in the Python example's `async for event in sub:` loop.